**Missing attendee streams in Zoom webinars**

An application connected to a Zoom webinar through RTMS may find no individual streams for attendees. The Zoom plugin's RTMS troubleshooting guide traces this to attendees being view-only and warns that their audio and video may not be offered separately. Its recommendation is to build without depending on attendee media. What the guide does confirm as available via RTMS, and what the design should rely on, is the audio and video of the webinar's panelists.